The Model deprecations page on Claude Platform answers two questions about any Claude model: what its lifecycle status is, and what retirement commitment it carries. Its coverage extends to every Claude model, so current models and legacy ones such as Claude Fable 5 are checked in the same place. For Claude Fable 5, released June 9, 2026, the status is Active (legacy), and retirement is set for no sooner than June 9, 2027. The page's address is https://platform.claude.com/docs/en/about-claude/model-deprecations.